**Picking how much Claude Code may do unasked**

To see a proposal before anything changes, use the read-only `plan` mode, which waits for approval. For a prompt ahead of risky edits or commands, Claude Code offers `manual`. If file edits can proceed freely while commands still need confirmation, `acceptEdits` fits. Automatic approval backed by a background safety check comes from `auto`, provided the model is supported and the organization has not disabled it in managed settings. These four are Claude Code's permission modes, and the shortcut that moves between them is Shift+Tab.